**From a one-line label to a useful explanation**

"Looks up an invoice" leaves Claude guessing about a tool you defined for Claude Managed Agents (beta). A fuller version says that the tool fetches one invoice, that it suits billing questions but not refunds, that its identifier parameter selects which invoice comes back, and that draft invoices are excluded. That covers function, right and wrong uses, parameter effects and limitations in three or four sentences, with room for more on complex tools. No other factor affects performance as much as this text, the custom tool's `description`.